Mei, a data scientist, has twelve MCP servers that run as local programs on her workstation and two hosted ones. At launch, Claude Code seems to bring the local ones up only a few at a time, although the machine has plenty of spare capacity.

Claude Code limits parallel MCP connections during startup with two separate environment variables. `MCP_SERVER_CONNECTION_BATCH_SIZE` is the maximum number of local stdio servers that connect in parallel, and its default is 3. `MCP_REMOTE_SERVER_CONNECTION_BATCH_SIZE` is the maximum for remote HTTP/SSE servers, and its default is 20.

Her two hosted servers are well under 20, so only the local limit needs raising. In `~/.claude/settings.json`:

```json
{
  "env": {
    "MCP_SERVER_CONNECTION_BATCH_SIZE": "6"
  }
}
```

A variable under the `env` key of a settings file applies every time `claude` runs, however it was launched.